Real-World Finance is Anthropic's internal evaluation of Claude on about 50 investment and financial analysis use cases. The cases span the generation and review of spreadsheets, slide decks, and word documents, and they reflect tasks commonly performed by analysts in investment banking, private equity, public investing, and corporate finance. The evaluation tests a combination of code execution and tool use agentic harnesses. Scoring combines rubrics and preferences that gauge finance domain knowledge, task completeness and accuracy, and presentation quality.